# How to Look Up a Skill by Origin in Terraform

These steps use `anthropic_beta_skill`, a data source in the Anthropic Terraform provider. The provider is in public beta, so breaking changes may require updates to the configuration shown here.

**1. Declare the provider.** Its only official source address is `anthropics/anthropic`, and `terraform init` installs it from the Terraform Registry.

```hcl
terraform {
  required_providers {
    anthropic = {
      source = "anthropics/anthropic"
    }
  }
}
```

**2. Add a filter.** The data source accepts three optional arguments, which are `skill_id`, `find_one_by` and `betas`. Inside `find_one_by` there is a single optional string attribute, `source`. Setting it to `"custom"` returns only user-created skills, and setting it to `"anthropic"` returns only Anthropic-created skills.

```hcl
data "anthropic_beta_skill" "mine" {
  find_one_by = {
    source = "custom"
  }
}
```

**3. Send extra beta values if the lookup needs them.** The `betas` argument is a list of strings. Each value goes into the `anthropic-beta` header in addition to whatever `betas` the provider itself already sets.

**4. Read the newest version.** The read-only attribute `latest_version_id` holds the ID of the newest Skill Version, which is the version that `latest` references resolve to. Every Skill holds at least one version, so this attribute is always set.

```hcl
output "newest_version" {
  value = data.anthropic_beta_skill.mine.latest_version_id
}
```